Oleg wrote `message.resource_links` to collect the files that a backgrounded MCP export tool produced, and his Python agent failed because the message has no such attribute.

In the Python Agent SDK, the `TaskNotificationMessage` dataclass, emitted when a background task ends, has no `resource_links` field. The list of files returned by reference lives in the `data` dict that the message inherits from `SystemMessage`:

```python
if isinstance(message, TaskNotificationMessage):
    links = message.data.get("resource_links")
    if links:
        print(message.tool_use_id, links)
```

Using `.get()` matters because the Claude Code CLI omits the key when the result had no links, and also on notifications for tasks that aren't MCP tool calls, such as background Bash commands. The CLI adds the key on `"completed"` notifications, and it requires Python Agent SDK 0.2.150 or later and Claude Code v2.1.257 or later.